Teachers at a language school send Claude syllabus requests through an internal tool. About half ask for a blank-page syllabus for a new course, and the rest attach last term's .docx file with a few corrections. The developer wonders whether one procedure can serve both.

Anthropic's example document-modification Skill gives the two cases separate paths. A Skill (in full, an Agent Skill) is a set of instructions that Claude loads from `SKILL.md` when a task calls for them. After a first step that decides between creating and editing, the example continues:

```markdown
2. Creation workflow:
   - Use docx-js library
   - Build document from scratch
   - Export to .docx format

3. Editing workflow:
   - Unpack existing document
   - Modify XML directly
   - Validate after each change
   - Repack when complete
```

A new course's syllabus is therefore generated with docx-js and exported. Last term's file is opened up instead: Claude unpacks it, alters the XML, runs validation after every single change, and repacks it once the corrections are done.